**Q: With text I often paste in one solved example before my real question. Can I do something like that with pictures when I call Claude on Vertex AI?**

Yes. That technique is one-shot prompting, and with images you do it by putting multiple image-text pairs in a single message. The example image and its answer come first, followed by the target image and your question:

```
[Image of 11 marbles]
The image above has 11 marbles in it.

[Image of 12 marbles]
How many marbles are in this image?
```

Each bracketed line stands for an image block. According to the Claude Academy course on Claude with Google Cloud's Vertex AI, providing the example significantly improves Claude's accuracy on the target image, and Claude answered 12 correctly there. Because the request holds multiple images, the maximum height or width is 2000px.